A delivery dispatcher subscribed to Claude Pro on his Android phone and is trimming monthly expenses. He isn't sure whether to cancel from a computer or from the phone. A Pro, Max, or Ultra subscription bought through Claude for Android is handled and paid for directly on the Android device, so the phone is the right place. In Claude for Android, he opens the side menu, taps the gear (or his initials or photo) at the bottom, and then taps "Billing." Next he taps "Manage subscriptions" and follows the prompts in Google Play to cancel. The cancellation takes effect when the current billing period ends, and finishing it at least 24 hours before the next billing date prevents the next charge.